A developer at a small company has been asked how long it takes to get a language model into live operations and which tools to use for it. Nevis, an AI platform for wealth management, offers one answer: it had Claude powering real operations within days. Nevis took two integration routes depending on the product. For its meeting intelligence products, the team uses Pydantic AI, which made integration straightforward. For search and document analysis across client data and communications, it works directly with the Anthropic API through the Python module. Anthropic's case study describes the rollout as production systems implemented in days with minimal engineering friction. The models Nevis selected were Claude Opus 4.5 and Claude Haiku 4.5.